**Q: I've administered plenty of software tools, and some settings are never IT's call alone. I assume Anthropic's "Claude IT Setup for Nonprofits" webinar flags which Claude settings I should take to leadership first. Is that right?**

Yes. One of the stated learning points of "Claude IT Setup for Nonprofits," Anthropic's on-demand webinar for people who administer Claude at nonprofits, is which settings need a leadership decision before the administrator changes them. That topic is paired with a practical one: the session shows where each setting lives in the admin console, the place where an organization's Claude controls are found. An administrator who watches it is meant to learn both how to find a given control and whether leadership has to decide on it before it is changed.